**Q: A colleague told me the claude-for-legal matter briefing won't run on a case we haven't formally logged yet, even if I'm in a hurry. Is that true?**

Your colleague is right. The `matter-briefing` skill in the litigation-legal plugin has a conflicts gate that it calls unbypassable. It tells Claude to check the matter log, `_log.yaml`, for the matter's slug (its identifier) before briefing. If the slug is absent, Claude is to refuse and route you to `/litigation-legal:matter-intake`, so that the conflicts check runs and the matter workspace is set up. The scripted refusal ends: "I won't build a briefing on a matter that hasn't been intaken — the conflicts check is the gate."